The agent behind a code review bot rewrote its saved notes on naming conventions, and the team preferred the earlier wording. Their developer has found the older entry in the change history and noted its ID, but he still needs the text itself.

He should fetch that one entry. Claude Managed Agents memory stores (beta) keep agent notes across sessions and save an immutable snapshot, called a memory version, whenever a memory changes. Retrieving an individual version returns every field the version list response has, plus the full `content` body. In Python, with `version_id` taken from the list and `store` as the memory store:

```python
version = client.beta.memory_stores.memory_versions.retrieve(
    version_id,
    memory_store_id=store.id,
)
print(version.content)
```

Listing helps him locate the right snapshot, and retrieving shows what it said. Past versions might be deleted after 30 days, so the one he wants must still be retained.